**Worked example: a single-cell RNA-seq analysis in Claude Science**

Anthropic lists single-cell RNA-seq analysis as a use of Claude Science, its beta research product: clustering and annotating millions of cells across tissues, surfacing marker genes, and tracing every figure to its code. Suppose a researcher takes on such a project.

**Choosing where code runs.** The code execution tools can be configured to run isolated on a local computer, in Anthropic's cloud, on a lab Linux box, on an HPC (high-performance computing) login node or on the researcher's own compute cluster. This researcher picks the cluster.

**Running the analysis.** Claude Science manages the environment that the analysis needs, writes batch scripts, and submits and manages the jobs. As the researcher iterates, variables, dataframes and loaded models remain in memory across the whole analysis.

**Revising a figure.** The researcher annotates a figure with a requested change. The agent reads the code that generated the figure and edits it directly. Genomic tracks and PDFs can be inspected in native form with nothing extra to install, and the write-up sits beside the analysis with rendered Markdown and LaTeX previews.

**Keeping the record.** Each figure, table and notebook includes its exact code and the environment that ran it. This record, called provenance, is designed so that a teammate can reproduce, edit or defend the result months afterward.

**Reusing the work.** The researcher saves the pipeline as a reusable skill, and every future session inherits it automatically. A connector to the lab's preferred tool would carry forward in the same way.